# Questions about inspecting Claude Tag channel rules and their environments

A channel rule in Claude Tag attaches bundles to Slack channels by name pattern and can choose the self-hosted environment for their new sessions. All pages mentioned here are under **Claude's access** at `claude.ai/admin-settings/claude-tag`.

**Where do I see the rules?**
The **Channels** tab lists each rule, and the row opens the rule's page. That page shows the rule's bundles and, for an Owner, **Add bundle**. An Owner can also remove the rule through **Delete rule** in the **⋮** menu.

**Which channels does a rule match?**
The **Matching channels** section of the rule's page lists the channels on the **Channels** tab whose names fit the pattern.

**How can I tell which environment one channel uses?**
On the channel's page, open the **Advanced** tab and look at **Environment** under **Sessions**. A line that reads "Currently" with an environment name and a pattern shows that a rule sets it.

**Does that line prove that sessions run there?**
Not in every channel. It can name the rule in a Slack Connect channel, or where Claude runs with channel-only access, even though sessions there ignore the rule's environment.

**Which conversations skip a rule's environment?**
Slack Connect channels, direct messages and group DMs, and channels where Claude has channel-only access because a guest is present. No notice from Claude marks the skip.

**Why does the line show a different pattern than I expected?**
More than one rule may match. A rule on the channel's workspace is used ahead of a rule for all workspaces. Between rules in the same scope, the pattern with more non-wildcard characters is used, so `inc-db-*` beats `inc-*` for a channel named `inc-db-outage`.